Finding a configuration that clears the quality bar can come ahead of any other work on latency. This is the order when a Claude API workload's current setup misses the bar on its eval. Once a combination of model, effort and thinking has cleared it, that combination takes over as the reference for the rest of the search. A measured latency search settles this case, a baseline that fails the bar, together with its decision rules.